**Do and don't: writing an agent harness with mid-conversation system messages (Claude Messages API)**

A harness is the application code that loops between Claude and its tools. On models that support the feature, including `claude-opus-5-6`, `claude-sonnet-5-5` and `claude-haiku-5-5`, it can append `role: "system"` messages to `messages` as a session unfolds.

**Do** report what the application detects. A drop in the remaining token budget below a threshold, a change in available tools, a toggled auto-approve setting and edited files on disk can each be sent as a system message so that the model takes them as facts from the operator.

```json
{"role": "system", "content": "The user turned auto-approve off."}
```

**Don't** let repeated reminders accumulate. For a nudge like "request independent reads together", issued after each batch of tool results, choose a turn-scoped system message. It is rendered for a single turn and is free from then on. The model receives just the newest one, and the history stays intact.

**Do** give a session-level mode a beginning, upkeep and an end. One system message can grant standing consent to something expensive, such as starting multiagent workflows automatically. Follow it with a short refresher every several turns and an exit notice once the mode is off.

**Don't** assume that one method of relaying interruptions fits every model. When a user sends a follow-up while tools are still executing, Claude Opus 5.6 can receive it as a system message after the next tool result, which lets it work the input into the current task and not treat it as a new request. With Claude Sonnet 5.5 and Claude Haiku 5.5, add the follow-up to the `user` message that carries the tool results, as a `text` block positioned after the last `tool_result`.